To let a product team manage web chat targeting in admin with no need to redeploy code, a developer puts the campaign web tag script in place and waits for `zoomCampaignSdk:ready`. After that, code can use `open/show/hide/close` whenever needed, and engagement events are listened for so they can feed analytics and CRM writes. That sequence is the web chat campaign launch scenario for Zoom Contact Center, one of five outlined by the partner-built Zoom plugin in Anthropic's knowledge-work-plugins GitHub repository.